A team lead is writing coding conventions for four developers who share a C++ project that embeds Zoom meetings on Windows. One of them likes to sort the lines at the top of each file alphabetically, and she needs to decide whether that is safe.

The Windows build-errors guide in the partner-built Zoom plugin for Claude (anthropics/knowledge-work-plugins) prescribes one include order and says it "is MANDATORY and must be followed in every file!" First comes `<windows.h>`. Second is `<cstdint>`, because the Zoom Windows SDK headers use `uint32_t` without including it themselves. Other standard headers come third, and the Zoom SDK headers come last.

```cpp
// 1. Windows header FIRST
#include <windows.h>

// 2. Standard int types SECOND (for uint32_t)
#include <cstdint>

// 3. Other standard headers
#include <iostream>
#include <vector>

// 4. Zoom SDK headers LAST
#include <zoom_sdk.h>
#include <meeting_service_interface.h>
```

Alphabetical sorting would move `<windows.h>` out of first place, so her conventions should fix this order instead.